An on-call site reliability engineer is about to give Claude Code more patience for long thinking, but he wants to know the cost on a bad day. If the model provider behind the company's Claude apps gateway stops responding, how long will developers sit waiting?

Raising `CLAUDE_STREAM_IDLE_TIMEOUT_MS`, Claude Code's stream idle timeout, also lengthens that wait. When an upstream hangs while the gateway keeps sending pings, plan for up to two streams of the full pings-only length before Claude Code gives up on streaming. With an upstream other than `provider: anthropic`, a value of `1800000` lets a stream stay on pings alone for about 37.5 minutes, so he should plan for up to two streams of that length. At `900000`, each can last about 22.5 minutes. He picks a value that still covers the longest thinking pause.